**Letting a capped Managed Agents session run with no spend limit**

Sometimes a Claude Managed Agents session was created with a maximum list cost and should now continue without any ceiling. Before acting, note that this change cannot be reversed for that session, so raising the cap is the alternative when a limit might be wanted later. To clear the cap entirely, update the session and set its budget to `None`. The Python call below, where `session` is the capped session, needs `anthropic>=0.121.0` and the Managed Agents beta header. Afterward the session's `budget` field shows `None`.

```python
BETAS = ["managed-agents-2026-04-01"]
client.beta.sessions.update(session.id, budget=None, betas=BETAS)
```